Package metadata can be stale, so it is not enough to support a finding that a dependency is copyleft or carries a non-OSI license, meaning a source-available license such as SSPL or BUSL that is not open source. For any finding of either kind, the actual license text must have been read. Claude is told to confirm this before handing over its memo, as one item on the quality checklist of `/ip-legal:oss-review` in the ip-legal plugin of Anthropic's claude-for-legal GitHub repository.